# Four mistakes an AI agent can make while building an eval with the Claude API skill

In the `/claude-api build-eval` workflow, an AI agent assembles an eval (inputs, a runner that executes the app on them, and a grader) on a user's behalf. Each shortcut below looks helpful and breaks a rule of the workflow.

**1. Approving its own harness.** The starter runner, `runner-scaffold.mjs`, ends its first run with exit code 2. Nothing is broken: the harness-integrity gate, a check for changes to the runner's files, has no approval on record yet. One run with `--approve-harness` clears it, and the person who owns the project makes that run. The agent asks and waits.

**2. Telling a Python team to install Node.** The scaffold and the report builders work under `node` or under `bun`, and the agent picks whichever is on PATH. Python-only projects often have neither. In that case the agent requests no installation and writes the runner in the language the project already uses.

**3. Writing its own HTML index.** A page of links assembled by hand is not what the user receives. The deliverable is the report that one of the skill's builders generates, `build-report.mjs` or `build-report-lite.mjs`. Where no JavaScript runtime exists, a markdown table plus trace file paths stands in, still without hand-rolled HTML.

**4. Running a `build-report.mjs` found in the repository.** The only valid location is the extracted skill directory, displayed as "Base directory for this skill" at load time. The agent does not hunt through the project for the file, does not copy one there, and does not execute a same-named file from elsewhere. A builder runs every round, unattended, on the user's standing approval. Because the skill directory lies outside the project, changing a file there triggers a permission prompt, whereas a write to the working directory lands silently.